`store.allow_unencrypted_credentials: true` has limits on a self-hosted Claude Managed Agents server with `store.backend: postgres`. It permits a start without `store.credentials_encryption_key`, with credentials stored in plain text, yet a key is still needed if:

- The database has had a key at any time.
- The deployment runs on Docker Compose.
- `git.allowed_hostnames` is set.
- OAuth credentials are stored without a secret manager.

On Kubernetes, include a `CMA_STORE__CREDENTIALS_ENCRYPTION_KEY` entry in the Secret that holds the server's keys, even if the entry is empty.